The LawY MCP server, used from Claude to work with LawY legal matters, has four tools for listing and searching and two for reading. The listing tools are `list_granted_matters`, `list_granted_folders` and `list_granted_documents`, and the search tool is `search_granted_documents`. Its pair of reading tools consists of `read_document_text` and `read_original_document`.